**Q: How do I search Confluence pages and get the body and labels back in the same call? And how do I get the next batch of results?**

Use the v1 endpoint `GET /rest/api/content/search`, which searches pages, blog posts, attachments and comments in Confluence Cloud. The `cql` parameter, a query in Confluence Query Language, is required. The endpoint also takes `cqlcontext` (JSON with `spaceKey`, `contentId` and `contentStatuses`), `expand`, `cursor` and `limit`.

For extra data, use `expand`. The API reference in the confluence plugin of Anthropic's claude-tag-plugins repository lists these as useful values: `space`, `version`, `body.view`, `body.storage`, `history`, `metadata.labels`, `ancestors` and `children.page`. The body comes from `body.storage` or `body.view`, and labels come from `metadata.labels`.

To paginate, follow the `_links.next` link in each response.